# Briefing memo: what changes for administrators under Claude Desktop on 3P

**Subject:** Administrative changes when leaving Claude Enterprise for Claude Desktop on a third-party provider (Claude Desktop on 3P)

**Billing.** Charges come from the cloud provider, and the organization pays for the tokens it consumes. There are no seat licenses.

**Where work is kept.** Each user's computer holds their conversation history, projects, and memory. Inference still happens off the device: prompts, responses, files, and tool outputs are sent to the organization's inference provider.

**Connectors.** The import from claude.ai doesn't carry connectors. They belong to the new configuration, and admins set them up there as managed MCP servers.

**Roles and model access.** Custom roles and model access settings have to be created again, both at the provider and in the new configuration.

**Audit logs.** Claude Enterprise audit logs stay behind. Before closing the organization, an Owner or Primary Owner can export the past 180 days. If the organization uses customer-managed encryption keys, the Compliance API is the route to use instead of that export.

**Actions**

1. List current connectors and plan a managed MCP server for each one that is still needed.
2. Record existing custom roles and model access settings so they can be rebuilt.
3. Assign an Owner or Primary Owner to retrieve audit logs before the organization closes.
4. Base the budget on token use billed by the provider.